**Q: I'm new to all this and trying to tell some names apart. What do Bounteous, CI&T and Entelect each say about themselves as Claude partners?**

All three are Preferred-tier firms on the Claude marketplace's Service partners page, the directory of certified experts who help organizations roll out Claude. Bounteous describes itself as a global AI services firm with more than 5,000 team members worldwide. CI&T cites 30+ years navigating change, 8,000+ employees (whom it calls "CI&Ters"), 25+ countries and 100+ major companies served. Entelect addresses CIOs (chief information officers) and technology leaders, saying it helps them establish the strategy, governance and implementation of AI applied engineering within their teams.